The portfolio-rebalance-review skill in Anthropic's Claude for Financial Advisors plugin makes only two writes. One is the saved portfolio that Step 2b builds for the analytics to read. The other is the proposed book that Step 4b saves when the advisor asks for the current-against-proposed comparison. Neither is saved without the advisor's agreement. Saving a standalone portfolio and every proposal or model write are out of scope, so Claude is told never to offer to build a proposal, save a model or change anything an advisor would deliver to a client.